Once a §8 trademark declaration has been filed, the next date to track is, according to the ip-legal portfolio skill, the §9 renewal 10 years out. Getting there takes three steps that the skill assigns to Claude: mark the matching deadline `status: filed`, store the `filed_date`, and compute the following deadline in the lifecycle. A user whose role is Non-lawyer must first answer with an explicit yes at the consequential-action gate, a confirmation step placed before any deadline becomes `filed`. Anthropic's claude-for-legal repository calls this procedure the manual update sub-mode of `/ip-legal:portfolio --update`.